The Configuration reference for MCP tunnels in Claude Enterprise deals with proxy settings and chart values. The proxy is the component that connects to MCP servers, and a server certificate with a 90-day lifetime identifies it to Anthropic when the setup component creates the certificates. The chart is the Helm chart used for Kubernetes deployments, where it also schedules renewal of that certificate. On Docker Compose, the operator schedules renewal instead.